**Signed in to claude.ai, but `/schedule` still doesn't work**

A claude.ai login can be present in Claude Code and still not be the credential in use, since other credentials rank above it. When that happens, the `/schedule` command for cloud scheduled tasks, which are in research preview, stays unavailable because it depends on a claude.ai subscription login. To clear the conflict, turn off any Anthropic profile or federation credential, delete `apiKeyHelper` from `settings.json` if it is there, and unset the shell variables `ANTHROPIC_AUTH_TOKEN` and `ANTHROPIC_API_KEY`.